To resend a refused request from `claude-opus-5-5` to `claude-opus-4-8` at lower cost, route both calls through one Python SDK function so that they share the same settings and beta. Check that `stop_details` exists and has type `"refusal"`, then forward its token. Here `client` is `anthropic.Anthropic()` and `messages` is the conversation:

```python
def send(model, messages, token=None):
    return client.beta.messages.create(
        model=model,
        max_tokens=1024,
        cache_control={"type": "ephemeral"},
        messages=messages,
        fallback_credit_token=token or anthropic.omit,
        betas=["fallback-credit-2026-07-01"],
    )

response = send("claude-opus-5-5", messages)
if response.stop_details and response.stop_details.type == "refusal":
    token = response.stop_details.fallback_credit_token
    response = send("claude-opus-4-8", messages, token)
```

This code redeems fallback credit, a beta feature of the Claude Messages API.